Looking for the files returned by a backgrounded MCP tool call among the attributes of a `TaskNotificationMessage` turns up nothing, because the Python Agent SDK dataclass defines no such field. The list sits in `message.data`, the dict inherited from `SystemMessage`, under `resource_links` (Python Agent SDK 0.2.150 or later, Claude Code v2.1.257 or later). Expect it to be absent when the tool's result contained no links, and on notifications about other task kinds, such as a background Bash command.

```python
if isinstance(message, TaskNotificationMessage):
    for link in message.data.get("resource_links") or []:
        print(link)
```